Skill loading in the Claude apps happens in three stages. A skill is a directory of instructions, scripts, and resources, and Claude doesn't read each one in full when a conversation starts. First, Claude sees every skill's name and one-line description. Second, when a request matches a description, Claude reads that skill's `SKILL.md` instructions. Third, Claude opens scripts or reference files only at the point where the instructions refer to them. The description matters because Claude sees it before using the skill.